Mintlify is an AI-native documentation platform that helps teams create, maintain and scale documentation sites built for both people and LLMs (large language models). Anthropic's "Powered by Claude" directory, a curated list of businesses that use Claude, tags it Creative content and Business intelligence. SuperNinja, from NinjaTech AI, is tagged Business intelligence. It is an AI agent for work that has its own virtual computer and completes workflows ranging from deep research to coding.